**Effort works in both the Messages API and Managed Agents. Are both named under its zero data retention and HIPAA status?**

Only one endpoint is named: `/v1/messages` with `effort`. That is the Messages API request where `output_config.effort` tells Claude how many tokens to spend, as in this Python SDK call:

```python
client = anthropic.Anthropic()

response = client.messages.create(
    model="claude-opus-5-6",
    max_tokens=4096,
    messages=[{"role": "user", "content": "Compare REST and GraphQL"}],
    output_config={"effort": "medium"},
)
```

For that endpoint, effort is eligible for zero data retention and eligible for HIPAA. The zero data retention side carries restrictions for Covered Models. No Managed Agents endpoint appears among effort's applicable endpoints, so effort's data handling status tells you about `/v1/messages` alone.